# Worked Example: What a Cached Prompt Costs on Claude Fable 5 and Fable 5.2

A support tool sends the same 200,000-token product manual with 41 requests, and each answer is 2,000 tokens long. With prompt caching, the manual is written to the cache once and read back afterward. This example assumes that all 40 later requests hit the cache, and it ignores the short questions. MTok means one million tokens.

**No caching, Claude Fable 5.** Input is $10 / MTok, so 8.2 MTok costs $82. Output is $50 / MTok, so 82,000 tokens cost $4.10. The Batch API halves both rates, giving $41 and $2.05.

**With caching, Claude Fable 5.**

| Step | Rate | Cost |
| :-- | :-- | :-- |
| One 5-minute write (0.2 MTok) | $12.50 / MTok | $2.50 |
| Or one 1-hour write | $20 / MTok | $4.00 |
| 40 reads (8 MTok) | $1 / MTok | $8.00 |

The manual now costs $10.50 or $12.00 instead of $82.

**Reads on Claude Fable 5.2.** The $1 read rate is 10% of Claude Fable 5's input price, but that ratio is not universal. Fable 5.2, Mythos 5.2, Fable 5.1 and Mythos 5.1 charge 2.5%. Opus 5.6, Opus 5.5, Sonnet 5.6 and Sonnet 5.5 charge 5%. Other models charge 10%.

Claude Fable 5.2 lists $8 input and $40 output per MTok, so a read costs $0.20 / MTok. The 40 reads drop to $1.60 and the output to $3.28. Fable 5.2 keeps the 1M context, 128K max output, always-on adaptive thinking and `high` default effort, and its knowledge cutoff is June 2026 instead of January 2026.